**Did it open the link or not?**

A cover-letter writing app lets applicants paste a company's "about" page, and the developer wants each log line to say how many pages were retrieved during the call. His current approach loops over content blocks and tallies them. The Messages API reports the figure directly when Claude's web fetch tool is used. It sits in the response's `usage` object, next to the token counts:

```json
{
  "usage": {
    "input_tokens": 25039,
    "output_tokens": 931,
    "server_tool_use": {
      "web_fetch_requests": 1
    }
  }
}
```

The path is `usage.server_tool_use.web_fetch_requests`, and here it shows one fetch. Logging it with `input_tokens` and `output_tokens` puts retrievals and token use on the same line. If the counts run high, the tool's `max_uses` parameter limits fetches in a single turn, and it has no default limit.